# Troubleshooting Expectations: When the MCP Progressive Disclosure Working Group Doesn't Do What You Asked

The Progressive Disclosure Working Group (WG) studies how Model Context Protocol (MCP) primitives, meaning Tools, Resources, Prompts and Tasks, could be organized. Each entry below describes a request that stalls because of the limits on the group's role.

**Symptom: the WG discussed a protocol change favorably, yet the change is not approved.**
Cause: approving spec changes is out of scope, and the WG has no authority to approve them.
Resolution: follow the SEP process, which is where the WG's recommendations flow.

**Symptom: a client ignores a pattern that the WG documented.**
Cause: the WG can document patterns, but it cannot require any specific client or server behavior.
Resolution: treat a documented pattern as a description and do not assume that every client or server follows it.

**Symptom: nobody will name the one correct organization strategy.**
Cause: this is intentional. The WG does not try to reach consensus early. It collects requirements from clients, servers and gateways, backs reference extensions of varied strategies, and avoids picking a canonical pattern too soon.
Resolution: share what happened when you deployed an extension. The WG documents trade-offs from real-world experience and uses such feedback to prioritize features and changes.

**Symptom: a proposal to disclose primitives according to a client's privilege level is called out of scope.**
Cause: organization for security is considered important, but it is beyond this group's mandate.
Resolution: do not expect the Progressive Disclosure WG to take that work on.